Two automated jobs at a tax-preparation startup need to stop in May. The reminder-drafting agent will be wanted again next January, while the agent for a discontinued product will never run again.

Both jobs are scheduled deployments in Claude Managed Agents, the beta feature that starts agent sessions on a cron schedule (header `managed-agents-2026-04-01`). The Deployments API has a different stop for each case. Pause is reversible: a paused deployment can be unpaused later. Archive is terminal: the schedule ends and the deployment can no longer be modified. With the Python SDK:

```python
# Seasonal job: can be unpaused in January
client.beta.deployments.pause(reminders.id)

# Discontinued job: permanent
client.beta.deployments.archive(old_product.id)
```

The reminder job belongs on pause, because archiving it would leave nothing to resume or edit next season.